**Locking our gateway down to the Claude for M365 endpoints: is prefix routing fine?**

Prefix routing lets extra paths through. A route that matches only the start of a path, such as `/v1/messages`, also forwards the paths beneath it, such as `/v1/messages/batches`.

When you restrict an LLM gateway to the endpoints that the Claude Office add-ins require, match each endpoint's full path, including the part of `gateway_url` that comes before it. With a Bedrock-format `gateway_url` of `https://litellm.example.com/bedrock`, one such path is:

```
/bedrock/model/{model-id}/invoke
```

Only the parts in braces vary.

The gateway must also keep answering the browser's `OPTIONS` preflight request, the CORS check, on each of those paths. The browser sends that request without the user's gateway token.